A surf school's assistant reads two kinds of pages: beach descriptions that rarely change, and a conditions page that is updated throughout the morning. An instructor notices that the wave height Claude reports lags behind the live page.

The Claude API's web fetch tool, which retrieves page content server-side, has a fetch cache. Setting `use_cache: false` bypasses it, and `web_fetch_20260309` and later versions accept the setting:

```json
{ "type": "web_fetch_20260318", "name": "web_fetch", "use_cache": false }
```

The developer's first idea is to switch this on for every request, but the setting is meant for two cases only: the user asks for fresh content, or the page changes quickly. Questions about current conditions qualify. Requests about beach descriptions should leave the setting out, unless the user asks for fresh content.